A component that loads on one Claude surface may not load on another, even when the plugin was published to the same place. The reason is that component support varies by surface, while the directory itself is common to claude.ai, Cowork, and the Claude desktop and mobile apps. So a plugin's presence in the directory tells you it is listed there, and the components that actually load depend on which of those surfaces the plugin is used from.